Kwame maintains an open source MCP server for a calendar service. A user opens an issue saying that Claude Code sends odd arguments to the event creation tool, and attaches a debug log line containing `the API refused this tool's input schema`.

The end of that line tells Kwame what to repair. It finishes with `The API said:` followed by the Claude API's reason for rejecting the schema. He reads the reason and fixes the tool's input schema on the server.

He has a second job too. After a refusal, Claude Code removes some or all of the schema and resends the request so that Claude can still call the tool, which means Claude's calls might not match what Kwame declared. His handler should validate the arguments it receives before acting on them.